Link a cloud account is the name of the setup task that ties an AWS account, Google Cloud project, or Azure subscription to an organization in Anthropic's Verification Portal for Claude Platform. It has three parts: identify the account, grant verification access, and verify. Until verification succeeds, the attempt is saved only in the browser of the person making it, so other admins see the account as not linked.